Before handing a billing bug to developers, Omar usually spends a long stretch hunting through old tickets, team messages and help articles. His small company keeps no connected customer database or bug tracker, and he wonders what Claude would draw on.

The customer-escalation skill in Anthropic's customer-support plugin lists the sources in its second step. It tells Claude to pull related tickets, the communication timeline and previous troubleshooting from the support platform. Chat supplies internal discussions and similar reports from other customers, and the knowledge base supplies known issues, workarounds and documentation. Two sources are used only if connected: the CRM (customer relationship management system), for account details, key contacts and previous escalations, and the project tracker, for related bug reports or feature requests and engineering status. Omar's setup leaves the first three.